Customer acquisition cost (CAC), in the performance-report skill of Anthropic's knowledge-work-plugins marketing plugin, is total marketing plus sales cost / new customers. CAC payback period is the months needed to recover CAC from revenue and indicates unit economics health. Two related metrics cover the pipeline: pipeline generated is the dollar value of opportunities created, and pipeline velocity is how fast deals move through the pipeline.